**How to review and revise a design with the Canva plugin for Claude**

Three of the Canva plugin's skills examine a design or act on remarks about it, and they can be requested in plain language once the plugin is installed.

*To get structured feedback,* use a prompt like the listing's example, "Give me feedback on this design's visual hierarchy". The design-feedback skill covers two subjects: visual hierarchy and accessibility.

*To check brand compliance,* ask "Check this Canva design against my brand kit". The brand-check skill audits the design across five dimensions:

- color palette
- typography
- logo treatment
- copy tone
- overall consistency

Issues that the audit raises are flagged with one of three labels: on-brand, off-brand or unverifiable.

*To act on remarks left on the design,* ask the plugin to read the comment threads on the Canva design and apply the suggested changes. It implements that comment feedback automatically.

*To make a change yourself,* describe it, as in "Edit the headline text in my Canva design". The edit skill modifies existing Canva designs using a safe transaction-based protocol. The plugin's listing says that all edits are previewed and approved before being committed, so expect to see a proposed change and approve it before it becomes part of the design.